An operations lead at an online bookshop watches order volume grow each season. The old order-processing application strains under the load, and he wonders whether a rebuilt version would simply cost more to run.

Anthropic's Code Modernization Playbook points the other way. It says that organizations using modern programming languages, frameworks and architectures create applications that handle increased workloads more efficiently than their legacy counterparts. It adds that these applications often do so with fewer resources and lower operational costs. The word "often" matters: the playbook describes a common outcome rather than a guaranteed one.

For the operations lead, the relevant comparison is how the old application and a modernized one each cope with a heavier workload, and what each costs to operate. The playbook files this benefit under speed and scale, one of four dimensions in which it says the returns of code modernization compound over time.